**Q: We're moving some workloads from Amazon Bedrock to Claude Platform on AWS. Our Bedrock private offer carries over automatically, right?**

Don't assume so. If you hold an existing Amazon Bedrock private offer, contact your Anthropic or AWS account representative before getting started with Claude Platform on AWS. That conversation is how you make sure your discounts are applied correctly.

The two products are billed differently: Amazon Bedrock is partner-operated and invoiced by the cloud provider, while Claude Platform on AWS is Anthropic-operated and billed through AWS Marketplace. The order of steps has a cost attached, because discounts cannot be applied retroactively to usage incurred before your private offer is accepted. Talk to the representative first, accept the private offer, and then move the workloads.